Every year a jewelry seller starts thinking about holiday posts in late November and notices the summer lull only once it has arrived. The retail boutique example of the content-strategy skill, in Anthropic's Small Business plugin, schedules content before each season begins, in a section titled "Seasonal opportunity".

The sample vintage clothing boutique described itself as dead in July–August, with peaks in April–May and November–December. For the summer slowdown, the brief plans clearance content for May/June with a "Summer refresh" angle for lighter pieces. It also suggests considering a flash sale, a short discount event, in early July to drive traffic during the slow season. For November–December, it positions leather jackets as holiday gifts and features gift guides in October. The jewelry seller can copy that timing by working back from her own peaks and lulls.